A developer has time for just one change this afternoon, and the one she cares about sits last on the suggested list. She wonders whether she can jump ahead and how the results would then be labelled. The support-desk as-tool example run in Anthropic's single-agent-loop-kit, on 2026-10-09, did this. The person chose item 4 of the worklist, calling the `diagnostics` subagent as a tool, as the session's one change, ahead of items 1 to 3 (merging `orders` and `shipping`, folding `returns`, folding `account`). The plan recorded it as their pick, not the default order. Because variant numbers follow the order in which changes are actually made, it ran as `v1`, compared with `baseline`. Items 1 to 3 were not started, and the next variant was to be `v2`, compared with `v1`.